`anthropic.MessageCreateParamsContainerUnion` is the type of the `Container` field on `anthropic.MessageNewParams` in the Anthropic Go SDK. The union has two variants. `OfContainers` takes an `*anthropic.ContainerParams` and loads Agent Skills, while `OfString` passes back a container id when no skills are in use. Both variants are non-beta and work on `client.Messages.New`.

```go
Container: anthropic.MessageCreateParamsContainerUnion{
    OfContainers: &anthropic.ContainerParams{Skills: skills},
},
// or
Container: anthropic.MessageCreateParamsContainerUnion{OfString: anthropic.String(id)},
```